How far can a script send what it reads from a page? As far as the browser's network access extends. Any address the browser can connect to is a possible destination for page content. Shrinking that set to the hosts a task needs is the job of egress rules on the browser's outbound connections. Those rules are a precondition for enabling `javascript_exec`, the script-running member of the beta browser toolset that Anthropic provides in its Python and TypeScript SDKs.